Merging to the main branch, deploying to production and making related changes like feature flags are always left to people at Block, not to large language models (LLMs). The reasoning is that some operations are critical enough to require guarantees, and the company was not ready to turn LLMs loose on its codebase. This policy was described by Bradley Axen, Block's Head of AI Capabilities, in an October 8, 2026 interview with Anthropic.